Part of an application may still import `httpx` and need to share clients, transports or exception types with v1 of the Anthropic Python SDK, which uses `httpx2`. Instead of editing every import, the application can redirect `httpx` to `httpx2` and `httpcore` to `httpcore2` process-wide with a single start-up call, `httpx2.alias_httpx()`. Timing matters: if `httpx` has already been imported, a `RuntimeError` is raised. Library authors should never make this call for their users, as it is intended for applications only.

```python
import httpx2

httpx2.alias_httpx()  # once, before anything imports httpx
```